**Q: I'm writing a small TypeScript script for our org and want to see our Academy enrollments. Does the Anthropic SDK have a call for that, or do I need to build the HTTP request myself?**

The Anthropic TypeScript SDK has a method for it, so a hand-built request isn't necessary. It sits in the organization namespace, under `academy` and then `enrollments`:

```ts
client.organization.academy.enrollments.list({ ...params })
```

Here `client` is your SDK client and `params` holds the request parameters. The method lists the organization's Academy enrollments by sending GET /v1/organizations/academy/enrollments, and its return type is `AcademyEnrollmentsPageCursor`. It takes no positional ID, only the params object. Look for it under `client.organization`, and note that the path uses the plural `organizations` while the SDK property is the singular `organization`.